**Our front end mixes UI5 with UI5 Web Components, and one older area uses Fundamental Styles. I gather the design-token side of the UI Theme Designer plugin in the Claude marketplace handles all three. Have I got that right?**

You have. UI Theme Designer is a plugin for coding agents, and one of its two skills answers questions about the SAP Design System and SAP Fiori design tokens. According to the plugin's marketplace listing, that skill covers theme parameters and component-level parameter usage in UI5, UI5 Web Components, and Fundamental Styles. You can ask about a theme parameter itself, or about how parameters are used at the component level in those three. The plugin's other skill handles a different subject: how-to and conceptual answers about UI theme designer on BTP.